Checking a number requires seeing how it was produced, and repeating an analysis requires the same steps on fresh data. Prophecy says its Claude plugin covers both needs for business teams: the workflow and code accompany each answer, and an approved workflow can either be put on a schedule or run again on new data in an identical way each time. The plugin's name is Prophecy DataGPT.